A trial screener keeps meeting the same trap. One note says the patient has a condition, another says the patient's mother had it, and a third says the patient does not have it. All three mention the condition, yet they mean different things.

Anthropic's clinical-note-extract skill, in the healthcare plugin of the anthropics/healthcare repository, handles this with the optional `finding` key in its extraction schema. The key is set to `true` when assertion context matters, as it does for a symptom, condition or exposure. It tells the worker, the subagent extracting from the note, to classify three axes per `references/assertion-classes.md`: `presence` (present/absent/possible), `temporality` (current/historical/hypothetical) and `experiencer` (patient/family_member/other).

```json
"home_oxygen": { "desc": "is the patient on home O2", "finding": true }
```

A variable such as a test date, which is none of those things, simply omits the key.